**Q: We unlinked a workspace from a customer's user profile last week, but reading its messages still gives 404. Would a different key help, or more time?**

Neither will. In Enterprise Frontier Safeguards (EFS) on Claude Platform, no key and no access token can read a message from a workspace that is linked to a user profile or was linked to one. Past linkage counts, so unlinking doesn't change the result, and retrying doesn't either.

A second case also survives retries: an access token can't read a message in the organization that carries your customers' traffic. That limit names access tokens specifically, while the linked-workspace limit covers keys too.

Turn to the bucket instead. If you hold it, look there for the message's Transcript. If your customer holds it, the review falls to them.